**Q: I've run sales teams for years, and a colleague on the marketing side mentioned the `validate-gtm-output` skill in the GetWhys plugin for Claude. I assumed it's only meant for marketing copy. Is that right?**

No, its stated scope is wider than marketing. The description of `validate-gtm-output`, the skill included in the GetWhys plugin in the Claude marketplace, says to use it for "ANY GTM task or question," with GTM meaning go-to-market. It names four kinds of work: marketing, sales, product, and customer-facing. Sales tasks are therefore within the scope that the description gives. As described, the skill grounds go-to-market work in four things from GetWhys: real buyer interviews, personas, brand voice, and messaging frameworks.